An iPhone app tester uses Claude Code on the desktop and wants Claude to work with the simulated phone shown beside her session. Her company's deployed settings require the sandbox, and she asks the Mac administrator what would let the two coexist.

The answer is `allowMobileSimulatorToolsOutsideSandbox`. This Claude Code setting lets Claude use the desktop iOS Simulator pane where managed settings require the sandbox. Managed settings are the ones an organization deploys.

The key itself has the scope `Managed`, so only that deployed configuration can hold it. The tester cannot put it in her user file `~/.claude/settings.json`, the app repository's `.claude/settings.json` or `.claude/settings.local.json`. The Mac administrator adds the key to the company's managed settings.